**Q: I've reviewed plenty of analysis plans that pick adjustment variables after seeing the data and never test model assumptions. What does Anthropic's clinical-trial-protocol skill put in writing on those two points?**

The skill's general statistical approach, in the anthropics/healthcare repository, pre-specifies its covariates: age, sex, the baseline value of the primary endpoint, and stratification factors, with room for other relevant covariates.

It names a check for each assumption. Normality is assessed with the Shapiro-Wilk test and Q-Q plots, homogeneity of variance with Levene's test, and proportional hazards with Schoenfeld residuals. When an assumption is violated, the protocol turns to transformations or nonparametric tests.